When a script needs to invite someone to an Anthropic organization, review existing invites or get rid of one, the Claude Admin API has a dedicated invites resource. Issuing an invite is `create`, reviewing them is `list`, and discarding one is `delete`. Python developers find those three methods on `client.beta.organization.invites`, CLI users run them as subcommands of `ant beta:organization:invites`, and raw HTTP callers target `/v1/organizations/invites`.